**Pending tool calls expire with their thread's work**

A pending tool call from a dynamic workflow run's thread in Claude Managed Agents (beta) becomes void when the run finishes with that thread or when the run ends. The server records no result for a void call and can refuse a later tool result with a 400. A confirmation sent too late returns 200, yet that status doesn't show the tool ran. An interrupt is different: afterward the call might still be waiting on your client.